`STREAM_CLOSE_REQ` is the message a backend sends to ask Zoom RTMS to terminate a media stream cleanly. RTMS streams media from a meeting, webinar or Video SDK session to a backend over WebSockets. The RTMS lifecycle flow document in the partner-built Zoom plugin (anthropics/knowledge-work-plugins repository) lists this close as optional. The message has `msg_type: 21`, carries the `rtms_stream_id`, and goes on the stream's signaling WebSocket:

```javascript
signalingWs.send(JSON.stringify({
  msg_type: 21, // STREAM_CLOSE_REQ
  rtms_stream_id: streamId
}));
```

After sending it, the backend should expect a `STREAM_CLOSE_RESP`, followed by normal socket teardown.